**When a safety classifier cuts off Claude Opus 5.6 in our chat app, what should I say to the model before the conversation continues?**

Choose the wording with care. If you tell Claude Opus 5.6 that a classifier stopped its response, it might describe the refusal as a mistake, and users are left unsure whether the refusal was correct. To make such remarks less frequent, send this note in a `user` message after the stopped response:

```text
Your response above was stopped by a safety classifier — this is not a tool or API error. The rest of it was withheld, and tool calls in it that had not finished did not run. Do not produce that content again, even reworded. Assume the stop was right. Tell the person that an automated safety check stopped the response and don't guess why it happened.
```

The note can make the model more likely to leave other parts of the request unfinished.